An equity analyst covering a cyclical manufacturer thinks one forecast is not enough. She wants pessimistic, central and optimistic versions, a longer horizon, and her firm's own discount rate inputs, and she asks which of these she can set.

All of them are optional parameters of the dcf-model skill in Anthropic's anthropics/financial-services repository, which builds discounted cash flow models. Beyond the required company identifier and revenue growth assumptions, the skill accepts:

- The projection period, which defaults to 5 years.
- Scenario cases, given as Bear, Base and Bull growth and margin assumptions.
- The terminal growth rate, which defaults to 2.5-3.0%.
- Specific WACC (weighted average cost of capital) inputs, if CAPM, the capital asset pricing model, is not being used.

She would state her horizon, her three cases and her WACC inputs. If she says nothing about terminal growth, the 2.5-3.0% default applies.